**The 5-minute prompt cache under 2-minute pauses**

The 5-minute prompt cache setting kept its price advantage when Anthropic inserted 2-minute pauses into a 20-issue triage job on Claude Sonnet 5.5. Each run cost 21% to 24% less than with the 1-hour setting. That range is near the figure of about 20% that the 1-hour setting's higher cache write price predicts for sessions with no pauses at all.